**Worked example: giving one Enterprise team Claude Cowork in the Chrome side panel**

Priya is an owner of an Enterprise organization. The operations team has asked for Claude Cowork in the side panel of Claude in Chrome, the extension that lets Claude use a person's own Chrome browser.

She starts with scope. The **Enable for your organization** toggle in Organization settings > Cowork covers everyone at once. Because she is on Enterprise, she can use groups and custom roles to enable Cowork for a specific team, so she does that for operations.

Next come the side panel's prerequisites. All paid plans support Cowork there, but Enterprise requires an owner to enable both Claude in Chrome and Cowork in the cloud.

For the cloud part, Priya finds "Run Cowork in the cloud" switched off, which is the Enterprise default. She turns it on, then grants the Cowork in the cloud capability to the operations group with custom roles. Had the HIPAA configuration been applied to Claude Code (local mode) and Cowork (local mode), this step would be impossible, since no setting turns on Cowork in the cloud in that case.

For the Chrome part, she goes to Organization settings > Claude in Chrome at claude.ai/admin-settings/browser-extension. She also arranges for the extension to be deployed or installed in each person's browser, which is still required.

A teammate then asks about Cowork on the web and in Claude Mobile. Priya explains that Pro, Max, Ultra, and Team plans (in beta on Team) have it, while Enterprise has it only when an owner enables it.